To restart a long Claude conversation from a summary written in client code without invalid reasoning in the history, keep no turns at all. Put the summary and the next instruction together in a single user message and send only that. No thinking blocks from before the summary reach the model, and the thinking generated afterward is valid. This satisfies the prefix check, the test that models with preserved thinking, like Claude Fable 5.1, apply to returned thinking against the conversation it came from.